A release engineer has written a Claude Code slash command with several jobs packed into it, and teammates keep messaging her to ask what it can do. She wants the command to explain itself when asked.

The documentation-patterns.md reference of the command-development skill, part of the plugin-dev plugin in Anthropic's claude-plugins-official GitHub repository, recommends a built-in help subcommand for complex commands. Its reasoning for embedded documentation is that it stays immediately accessible to users and maintainers. The template checks the first argument, `$1`, against three spellings of a help request, prints the help text and exits before regular processing begins. Shortened, it looks like this:

```markdown
if [ "$1" = "help" ] || [ "$1" = "--help" ] || [ "$1" = "-h" ]; then
  **Command Help**

  USAGE:
    /command [subcommand] [args]

  Exit.
fi

[Regular command processing...]
```

A teammate typing `help`, `--help` or `-h` reaches the same text.